**Where profile reads block in the Anthropic Rust SDK**

Developers tracking which calls in a Rust program perform blocking I/O should know that loading an Anthropic credential profile is one of them. Reading a profile, whether the one named in `ANTHROPIC_PROFILE` or the active profile that `ant auth login` saves to by default, is done with blocking I/O in the Anthropic Rust SDK. The call responsible is the builder's `build` method, which consults profiles during its credential search when `ANTHROPIC_API_KEY` and `ANTHROPIC_AUTH_TOKEN` are both unset.